**Does the API hold on to a mid-conversation instruction?**

*I pictured a mid-chat system message as state that Claude's servers save. Doesn't that rule out zero data retention?*

It doesn't. In the Messages API, a mid-conversation system message (a `role: "system"` entry in `messages`, sent to `/v1/messages`) is part of the request's shape. It flows through the standard inference path, and nothing is stored server-side after the response. The feature is eligible for zero data retention, with restrictions that apply to Covered Models, and it is also eligible for HIPAA readiness. Availability is narrower than universal: only select models support it, and the list varies by platform. For an unsupported model, migrate to a supported one or use the top-level `system` field.